**Four wrong guesses about Managed Agents vaults, corrected**

Developers who come from other APIs often carry assumptions into the vault feature of Claude Managed Agents, a beta feature in which a vault stores secrets called credentials. These four guesses are mistaken.

**Guess: changing a vault or credential takes `PATCH` or `PUT`.** Updates go out as `POST` to the path of the resource being changed. UpdateVault and UpdateCredential look like this:

```
POST /v1/vaults/{vault_id}
POST /v1/vaults/{vault_id}/credentials/{credential_id}
```

**Guess: archiving is just another name for deleting.** The API defines them as distinct operations. Deleting has its own HTTP method: `DELETE /v1/vaults/{vault_id}` is DeleteVault, and `DELETE /v1/vaults/{vault_id}/credentials/{credential_id}` is DeleteCredential. A request to an `/archive` path calls ArchiveVault or ArchiveCredential instead.

**Guess: every MCP credential in a vault is a fixed token.** A vault stores MCP credentials in two forms. One is a static bearer token. The other is an OAuth credential, and that form comes with auto-refresh.

**Guess: vaults serve MCP and nothing else.** A vault also holds `environment_variable` credentials. This type is meant for a secret that has to appear in outbound requests, and it is substituted into those requests at egress, the point where they leave.

In the Python and TypeScript SDKs, the first two corrections map to method names: `client.beta.vaults.update`, `client.beta.vaults.delete` and `client.beta.vaults.archive` are three different methods, and `client.beta.vaults.credentials` has its own `update`, `delete` and `archive`.